**Q: Could someone explain the two keys under `tunnel:` in the MCP tunnel chart's `values.yaml`? First time using it.**

In a programmatic-access install of Anthropic's Helm chart, the block looks like this:

```yaml
tunnel:
  id: ""
  tokenVersion: "1"
```

`id` decides which tunnel the deployment attaches to. An empty string tells the chart's setup hook to create a tunnel during install. A `tnl_...` value attaches to an existing tunnel that you created in the Claude Console.

`tokenVersion` controls token rotation. Increment it, for example from `"1"` to `"2"`, and the tunnel token is rotated on the next upgrade. MCP tunnels on Claude Platform are a research preview, so you need to request access before trying them.